Hallucination is the term for a language model producing text that is factually wrong or that conflicts with the context it was given. Claude is not exempt: even the most advanced language models sometimes do this. For developers building on Claude, the concern is practical, since hallucinated output can undermine the reliability of an AI-driven solution.